The fact that one agent started a workflow is no reason to assume it held the right permissions. For that reason Anthropic's Zero Trust for AI Agents guide asks that every step of a multi-agent workflow check authorization, and that an agent confirm another agent's identity and authorization before taking on a task delegated to it. It also recommends, where possible, logging all communication between agents and flagging unusual delegation patterns for review. These measures establish what the guide calls explicit trust boundaries.